Everything pointed to an alert going out: the overnight review at a parking-app company finished normally, it turned up a new dangerous-looking session from the permit-renewal agent, and mail had been configured for weeks. No message reached the on-call address.

This email was due, since risk detection on a self-hosted Managed Agents server emails when a daily check finds new high-risk sessions. Two steps help diagnose it. First, send a test email. Second, search the server log for two strings: `risk detection email` and `refused some addresses`. The company runs on Kubernetes, so this command prints the log to search:

```bash
kubectl -n cma-server logs -l anthropic.com/role=server --tail=-1 --prefix
```

On Docker Compose, the command is `docker compose logs migrate cma-server`. Do the search before any restart of the server.